Two questions tend to come up when evaluating a Java client for the Claude API: how requests get assembled, and whether calls must be synchronous. For the Anthropic Java SDK, the second answer is no, since asynchronous operations are available as well as synchronous ones. As for assembly, each setting is a chained method call on a builder, ending in `build()`:

```java
MessageCreateParams.builder()
    .model(Model.CLAUDE_OPUS_5_6)
    .maxTokens(1024L)
    .addUserMessage("Summarize this release plan")
    .build();
```

This approach is called the builder pattern, and `MessageCreateParams.builder()` is its entry point for message requests.